Before a program on the Claude API declares the wait tool or sends a `tool_result` block with `status: "running"`, it may need to know whether the chosen model accepts them. That question can be answered in code, without sending a Messages API request first. The program looks up the model in the Models API and reads the value that describes async tools support:

```
capabilities.async_tools.supported
```

This check is described for the Claude API; other platforms, such as Amazon Bedrock, have their own lists of supported models.